A chief technology officer is drafting next year's plan. His teams already produce code quickly with AI help, and he wants to see what a company further along intends to tackle next.

Doctolib's stated priorities, in Anthropic's Claude Code case study, follow the bottleneck. The healthcare company was replacing line-by-line code review with a risk-based model, in which AI assesses how much scrutiny each change requires. It then planned to turn to the stages after review: deploying and validating code. Mike Aidane, VP of Platform Engineering at Doctolib, described the goal as a vision: "Our vision is a software factory where engineers build and maintain the agentic loops." He continued: "Agents write most of the code. Engineers decide when to step in, steer, or raise a concern. The next step is focusing human attention where it matters most."